The chart version and chart digest identify the Helm chart that you verified and installed for a Claude Enterprise MCP tunnel. After the install, record both of them beside `values.yaml`, the file that holds the chart's values. Each later change to the deployment needs the version and the digest.